**A Claude Code denial that says to use shorter values or a file**

If Claude Code refuses a shell command with a message advising shorter values or a file, the cause is the size of the text that the command's variables expand to. The November 17, 2026 release, Claude Code 2.1.327, introduced this denial. It applies to Bash commands whose variables, once expanded, produce very long text.